**Our servers' clocks drift a little. How much leeway should I give when deciding whether a Claude Tag token has expired?**

Up to 60 seconds. The expiry check on the identity token that Claude Tag presents through Federated agent access requires the `exp` claim to be in the future, and you may allow as much as 60 seconds of clock skew in that comparison.

For scale, `exp` is set 10 minutes (600 seconds) after `iat`, the issue time, which is counted in seconds since the Unix epoch. A token with `exp` of 1756600600 that arrives more than a minute past that moment fails the check, and your verifier should reject it.